An architect is drawing a system diagram for a real-estate listing generator. One box is unlabeled: where do the prompts and the generated descriptions go after the app calls Claude through the company's AWS account?

On Claude Platform on AWS, Anthropic is the party that processes and stores customer content such as prompts and outputs, and it does so on AWS infrastructure. One condition depends on the age of the workspace. If the workspace was created before September 18, 2026, 00:00 UTC, Anthropic might process and store that content outside AWS.

To label the box correctly, the architect checks when the listing app's workspace was created. For a workspace created after the cutoff, the label is "Anthropic, on AWS infrastructure". An older workspace needs a note that content might be handled outside AWS. Anthropic's data use policies at `https://www.anthropic.com/legal` describe the handling of content and metadata.